An operations analyst likes working in Claude Code but rarely writes software. He wants it to act as a general assistant throughout his sessions and not as a coding helper.

Output styles are meant for this kind of change. Anthropic's June 18, 2026 article on steering Claude Code recommends them for significant role changes, with code assistant to general assistant as its example. An output style is injected into the system prompt at session start and overwrites the default system prompt. It is never compacted, so it stays in place when Claude Code compacts a long conversation.

The context cost is high, since the style occupies the context window. If the analyst wanted only a different tone, response length or formatting, Anthropic points to appending the system prompt instead.